# Decision guide: retry, repair the request, or change something outside it

After a failed Claude API call, pick one of three responses.

**Retry, for a 429 or a 5xx.** The Anthropic SDKs already repeat these requests with exponential backoff, by default with `max_retries=2`. Change `max_retries` when the application needs a different number of attempts. A 429 caused by the monthly spend cap is the exception, since retries fail until access resumes.

**Repair the request, when it contains a mistake.**

- A 404 can come from a typo in the model ID. Compare the string with a valid one such as `claude-opus-5-6`.
- A 400 follows when the first entry in `messages` has the role `assistant`, because the first message must be `user`.
- On Claude Haiku 5.5, the end of the array matters too. Assistant prefill, where the client supplies the start of the reply as a final assistant message, returns a 400. Code inherited from Haiku 4.5 should finish `messages` with a user turn and get its format from structured outputs.

**Look beyond the payload, when the request is sound.**

- A 401 can result from an API key that was written into code and leaked. Keep the key in an environment variable such as `ANTHROPIC_API_KEY`.
- A 400 on every request may reflect the organization's data retention setting. With zero data retention (ZDR) or retention below 30 days, Fable 5/5.1/5.2 and Mythos 5/5.1/5.2 refuse all requests, and so does Claude Opus 5.6 unless the organization is authorized. Rewriting the body changes nothing. Switch to a model without the requirement, such as `claude-opus-5-5`, unless the user chooses to turn retention on.